**Stuck on the Scope screen in Google Admin while allowing the Claude Console for Claude Models on Google Cloud (Anthropic managed). What happens if I leave the top unit selected, and how do I narrow it?**

Leaving the top organizational unit selected covers everyone. To narrow it, target the people who hold `roles/claude.admin`, the only predefined IAM role of Claude Models on Google Cloud (Anthropic managed) that opens the Claude Console. Under **Scope**, click **Select org units**, then **Include organizations**. Select the checkbox for each organizational unit those people are in, click **Select**, and then click **Continue**. If your Claude admins are spread over several units, check every one of those units.